**Q: Moved an agent from Claude Haiku 4.5 to Claude Sonnet 5.6, added a browser use toolset, now getting 400s. We send `fine-grained-tool-streaming-2025-05-14`. Related?**

A: Yes, that header would cause it. On Claude Sonnet 5.6, `fine-grained-tool-streaming-2025-05-14` returns a 400 error when the request includes a computer use or browser use toolset.

Remove the header and set a flag on individual tools instead. Add this to each user-defined tool that needs the behavior:

```json
{ "eager_input_streaming": true }
```

The same replacement applies when migrating to Claude Sonnet 5.6 from Claude Sonnet 4.5 or Claude Sonnet 4. It is also the recommended change for requests that include neither toolset, since Claude Sonnet 5.6 doesn't need the header.